**Q: I was planning to hold Claude plugins back until people master the basics. Aren't they an advanced feature?**

Holding them back slows people down. A plugin packages skills (instructions for specific tasks) with connectors (access to your tools), and users who install one and run its skills early learn Claude faster. As an admin, make sure relevant plugins are available coming out of the pilot, the first rollout phase with a small group of champions. Also put directions for using plugins in your launch communications, so that a finance analyst, for instance, knows how to install the Finance plugin and run its skills. The help article "Manage plugins for your organization" covers the admin side.